Nervous about a character model she has spent months on, Aiko hesitates before asking Claude to delete leftover objects. She pictures it rewriting her .blend file on disk the moment she sends the request.

That is not how the Blender connector in Claude Desktop works. Claude operates on the scene currently open in Blender, through Blender's Python API, and does not edit the .blend file directly. The changes apply to Aiko's session, and they are written to disk when she saves in Blender. She can therefore look over the scene after Claude finishes and before she saves. The timing matters in the other direction too, since work she wants in the file needs that save. Aiko can also ask Claude to show its Python code first if she wants to review it.